**Session isolation in a Managed Agents cloud environment**

Session isolation in Claude Managed Agents (beta) comes from the container model of cloud environments. Each session receives its own isolated Linux container, and `bash` and the file tools work inside it. As a result, sessions have no filesystem state in common. Memory stores are the exception to this separation: when several sessions attach the same memory store, all of them share that store.